**Where does `policyHelper` have to be set for Claude Code to actually run it?**

Two conditions must hold. First, Claude Code looks for `policyHelper`, the setting that names an executable computing managed settings, in one place: the managed source it would select under `"first-wins"`, the mode in which a single selected source supplies the policy. Second, that selected source has to be one of three kinds:

* the macOS plist
* the Windows HKLM registry
* the managed settings file

If the selected source is anything else, the helper doesn't run. A `policyHelper` value in a lower source is ignored even when the selected source sets none, and that stays true when `managedSourcesBehavior` is `"merge"`.